**Quick check on Message Batches: does leaving resumption switched off keep a batch inside zero data retention?**

It doesn't, because the batch was never inside it. Message Batches aren't eligible for zero data retention (ZDR), and neither are message threads. Their status stays the same whether or not a request enables Resumable Messages, the Messages API beta that lets a single assistant turn pause and continue in a later request. Resumable Messages are eligible for ZDR on their own, subject to the data retention requirements of the model you call. That eligibility doesn't carry over to threads or batches, and turning resumption off doesn't make either of them eligible.